Picture an inventory assistant on Claude Haiku 5.5 that has a stock lookup tool and must reply in JSON. It sends back JSON, yet the lookup that the answer depended on was never called. If the Claude API request set `"thinking": {"type": "disabled"}`, this matches a known behavior: Claude Haiku 5.5 can omit a needed call when thinking is off and the output is JSON. Requests that pair JSON output with your own tools should run with adaptive thinking.